The plugin's page in claude.ai displays adoption and activity figures for a plugin or skill used inside an organization on claude.ai. A plugin is a package people add once, and a skill teaches Claude a workflow, including its steps, defaults and what good output looks like. Figures for a listing in Anthropic's directory are elsewhere, in the developer portal.